**Q: Artifacts in Claude Code work at home but not on the office VPN. What should I ask the network team for?**

Ask them to let `api.anthropic.com` through the proxy, VPN, or web filter. Whether artifacts (the live pages Claude Code publishes to claude.ai) are allowed comes from your organization's policy, and Claude Code loads that policy from `api.anthropic.com`. When it can't load the policy, artifacts are unavailable, and Claude says why when you ask for one. Claude Code keeps retrying in the background, and artifacts become available once the policy loads and allows them. If the policy loads but doesn't allow artifacts, opening the network path won't enable them.